**Claude called `wait` while my database migration ran, and the migration just finished. Do I need one request for the wait and another for the outcome?**

One `user` message handles both. With async tools on the Messages API, you first answered the migration call with a `tool_result` whose `status` was `"running"`. Its outcome is a late result: a new `tool_result` block that reuses the `tool_use_id` of that original call, placed in your next `user` message. The answer to the `wait` call goes alongside it:

```json
{
  "role": "user",
  "content": [
    { "type": "tool_result", "tool_use_id": "toolu_02", "content": "A result arrived." },
    { "type": "tool_result", "tool_use_id": "toolu_01", "content": "Job 7: migration finished, 14 tables updated." }
  ]
}
```

Here `toolu_02` is the `wait` call and `toolu_01` is the migration call. The second block has no `status`, because a final late result doesn't need one.